**Q: I remember California's age-appropriate design law being in force, like the UK's. Does the claude-for-legal currency watch back that up?**

Only the UK half. The product-legal plugin's currency watch, a list of legal areas likely to have changed, recorded at its May 2026 verification that the UK AADC (Age Appropriate Design Code) was in force, while the California AADC, AB 2273, was enjoined. It tells the reader to verify the current status of *NetChoice v. Bonta* for California. It also recorded that multiple other state AADC-style laws were pending or in force. At the federal level, it flagged KOSA and other children's online safety bills as changing frequently and needing a status check.